"Restrict verified-domain connectors to your enterprise" is a toggle in the Connector domain restriction section for Claude Enterprise organizations that have verified a domain. An Owner, Primary Owner, or custom role with Identity & Access set to Manage scrolls to that section and switches it on. From then on, outside Claude accounts can't make new connections to supported connectors with a verified-domain email address. The toggle can be turned off at any time. It is separate from domain capture, which can't be reversed once enabled.